**Does sequence matter when picking up a running Claude Managed Agents session from Java, or can I make the calls in any order?**

Follow a fixed order of three steps. Open the live stream in try-with-resources, list the session's history inside that block, and only then iterate the stream:

```java
try (var stream = client.beta().sessions().events().streamStreaming(session.id())) {
    // 1. The stream is open and buffering.
    for (var past : client.beta().sessions().events().list(session.id()).autoPager()) {
        // 2. Record each past event's id.
    }
    for (var event : stream) {
        // 3. Handle live events, skipping ids already recorded.
    }
}
```

Because the stream is opened first, it is already buffering while you read history. An event can then show up in both places, which is why you record ids and skip repeats. The direct `for` loop over `stream` requires Anthropic Java SDK 3.3.0 or later.